**Is `choices[0]` all there is?**

*Every example I copy uses index zero. With Claude behind the OpenAI Python SDK, could I be dropping other answers? I also want to know why generation ended.*

You aren't missing anything. In responses from the Claude API's OpenAI SDK compatibility layer, `choices[]` always has a length of 1. That single entry's `index` and `finish_reason` fields are both fully supported, so given the `response` returned by `client.chat.completions.create(...)` you can write:

```python
choice = response.choices[0]
print(choice.index, choice.finish_reason)
```

The request side matches this behavior. The `n` field must be exactly 1, and any other value returns a 400 error.